**Questions and answers about Qase Test Management on the Claude marketplace**

*What is Qase Test Management, as it appears on claude.com?*
It is a plugin that can be added to Claude from the Claude marketplace. Its page is claude.com/marketplace/plugins/qase-test-management.

*Which system does the plugin work with?*
The plugin integrates with the Qase Test Management Platform. Its marketplace listing characterizes that integration as comprehensive.

*What can someone manage with it?*
The listing states the scope in one sentence: "Manage test cases, runs, plans, suites, environments, and milestones." That makes six categories of items in the Qase platform.

*How many tools does it include, and what are they called?*
Thirteen tools are listed. In alphabetical order they are `qase_api`, `qase_case_upsert`, `qase_ci_report`, `qase_defect_upsert`, `qase_discover_tools`, `qase_get`, `qase_project_context`, `qase_regression_run`, `qase_result_record`, `qase_run_upsert`, `qase_triage_defect`, `qql_help`, and `qql_search`.

*Do all of the tool names start with `qase_`?*
No. Two of the 13, `qql_help` and `qql_search`, use the prefix `qql_`, while the other 11 use `qase_`.

*Is there a separately named tool for each of the six categories?*
The names do not line up one to one with the categories. "Case" appears in `qase_case_upsert`, and "run" appears in `qase_run_upsert` and `qase_regression_run`. None of the 13 names mentions plans, suites, environments, or milestones, even though the listing says that the Qase Test Management plugin manages those as well.